The settings screen of a recruiting platform should show each employer a badge saying whether their Claude account is connected. Today the developer trusts a flag saved on the day of linking, which goes stale.

With linked billing in the Claude Platform OAuth beta, the back end can ask directly by calling `GET /v1/user_profiles/{id}` with the employer's user profile ID. The request carries the app's client ID in the `oauth_app_id` query parameter and the beta header `user-profiles-search-2026-08-30`. It authenticates as the app's operator service account, whose access token is held here in `ANTHROPIC_AUTH_TOKEN`:

```bash
curl "https://api.anthropic.com/v1/user_profiles/uprof_01HV9Z?oauth_app_id=clid_01ABcDeFgHiJkLmNoPqRsTuV" \
  -H "authorization: Bearer $ANTHROPIC_AUTH_TOKEN" \
  -H "anthropic-version: 2026-10-21" \
  -H "anthropic-beta: user-profiles-search-2026-08-30"
```

The badge can then be drawn from `connection_status.type` in the response, which describes the profile's connection to that app.